# Troubleshooting Claude Code: sandbox, background commands and spawned agents

**Symptom: a warning about the sandbox appears at startup.**
Check for missing sandbox dependencies. Before Claude Code 2.1.78 (March 17, 2026), the sandbox was silently disabled when `sandbox.enabled: true` was set and its dependencies were absent. That release fixed the security issue by showing a visible startup warning. For an error exit instead of an unsandboxed run, 2.1.83 (March 25, 2026) added `sandbox.failIfUnavailable`.

**Symptom: a sandboxed command cannot read a path inside a blocked area.**
The path probably falls within a `denyRead` region, an area where the sandbox refuses reads. Version 2.1.77 (March 17, 2026) added the `allowRead` sandbox filesystem setting, which re-allows read access within such a region, so the wider denial can stay in place.

**Symptom: a background bash task was killed after producing a great deal of output.**
Look at the volume it wrote. Starting with 2.1.77, Claude Code killed background bash tasks once their output exceeded 5GB, which keeps a runaway process from filling the disk. Reduce what the command prints before running it again.

**Symptom: passing `resume` to the Agent tool no longer continues an agent.**
The Agent tool, which spawns agents, stopped accepting a `resume` parameter in 2.1.77. The replacement addresses the earlier agent by its ID:

```
SendMessage({to: agentId})
```

An agent that has already stopped is not an obstacle. In the same release, `SendMessage` began resuming stopped agents automatically in the background, where it had previously returned an error.